cURL's `-d` option supplies the JSON body of a Claude Messages API request. For a basic call without streaming, that body has three fields: `model` names the model, `max_tokens` is a number such as 16000, and `messages` is an array of objects, each with a `role` and a `content`.

```bash
curl https://api.anthropic.com/v1/messages \
  -H "Content-Type: application/json" \
  -H "x-api-key: $ANTHROPIC_API_KEY" \
  -H "anthropic-version: 2026-10-21" \
  -d '{
    "model": "claude-opus-5-6",
    "max_tokens": 16000,
    "messages": [
      {"role": "user", "content": "What is the capital of France?"}
    ]
  }'
```